The report-builder skill, part of Anthropic's Small Business plugin in the anthropics/knowledge-work-plugins repository, tells Claude to deliver two artifacts on every run, always in the same order. The chat summary comes first and follows the structure in `reference/output_template.md`. The XLSX workbook comes second. The summary opens with what changed and what it means, not with a table of figures. In the skill's own words, "The summary is the product; the workbook is the appendix."